**When the answer never comes, or comes incomplete**

Ravi develops an MCP (Model Context Protocol) server for scheduling equipment repairs. Some users close the app when asked for a serial number, and others need asking more than once. His first draft counted on a reply always arriving.

Multi Round-Trip Requests in the MCP 2026-07-28 specification covers both cases. After returning an `InputRequiredResult`, the response that says more input is needed, a server MUST NOT assume the client will fulfil the `inputRequests` or retry the original request. Ravi's logic has to stay correct if no retry ever appears.

Asking repeatedly is permitted. The server MAY return an `InputRequiredResult` on multiple attempts at the same request, prompting the user until it has what it needs. If a retry lacks necessary information that was requested, the server SHOULD send a new `InputRequiredResult` asking again instead of returning an error.